The rollout ticket for a restaurant group's weekly reporting dashboard has seven subtasks, each reading "ask this brand's admin for a Claude credential." The developer expects to wait a month for replies.

Six of those subtasks can be closed. On the Compliance API, one Compliance Access Key that covers the parent organization returns data from every linked organization beneath it, so a single key reaches the entire tree. The dashboard lists the organizations once and then walks each one with the same key.

Reporting dashboards are one of the typical jobs for the Compliance API's directory endpoints, which list the organizations, users, roles, and groups of a Claude Enterprise organization. The others are seeding eDiscovery user lists and reconciling group membership against an external system of record. For directory enumeration, create the key with both `read:compliance_org_data` and `read:compliance_user_data`.